**Q: Checking my understanding: a finished TestDino audit is a score plus a markdown write-up, and both get submitted?**

Correct. The TestDino plugin's `testdino-audit` skill describes the completed report on Playwright test code as a score and a markdown report, and submitting it is the fourth step of the skill's preferred flow. The tool depends on what the TestDino MCP server exposes. With the current split tools, the report is sent with `submit_audit_report`. When only the legacy `test_audit` tool is available, the submission uses `action: "analyze"` plus `score` and `markdownReport`. On the legacy tool, that same `analyze` action with no `score` fetches the audit context instead.